Upgrading a code-review bot from Claude Sonnet 5.6 to Claude Opus 5.6 looked like a pure rename to its maintainer. The bot uses the Messages API, names a Sonnet model as its advisor through the advisor tool (beta), and names another Sonnet model as a fallback.

Part of it is that simple. Settings for thinking and tool choice carry over from Claude Sonnet 5.6, and both models default to `medium` effort.

The rest needs attention. Any Sonnet model named as an advisor or a fallback has to be replaced. For advisors to Claude Opus 5.6, the API rejects Sonnet models, Haiku models, and Opus models before Claude Opus 5. The maintainer also checks the data retention requirement of Claude Opus 5.6, since a request that misses it can return a 400 error. Budget matters too: input and output prices are higher than on Claude Sonnet 5.6.